**Q: Surely an admin can do anything to any schedule? I'm documenting permissions for self-hosted Claude Managed Agents and want to get this right.**

Administrators have less control than that. For a scheduled deployment (an agent that the server runs at set times), the actions divide this way:

| Action on a scheduled deployment | Who can do it |
| --- | --- |
| Read, pause, or archive anyone's | An administrator |
| Update, unpause, or run manually | Only the creator |

An administrator can therefore inspect or stop another person's deployment but can't edit it or trigger a run. Pausing deserves a note in your document: an administrator who pauses someone else's deployment can't resume it, because unpausing belongs to the creator.